**Worked example: laying out an NDA template**

Suppose an in-house team using the `/legal-response` skill from Anthropic's Legal Productivity Plugin wants a template for sending its standard form NDA (non-disclosure agreement). That is one of four NDA responses the skill covers. The other three are accepting a counterparty's NDA with markup, declining a request with an explanation, and renewing or extending an NDA.

The skill supplies a markdown format. A header gives the template name, category, version, last reviewed date and approver, and seven sections follow. Below, the Body holds bracketed slots for the four elements the skill expects in an NDA template: purpose, standard terms summary, execution instructions and timeline expectations.

```markdown
## Template: {{template_name}}
**Category**: {{category}}
**Version**: {{version}} | **Last Reviewed**: {{date}}
**Approved By**: {{approver}}

### Use When
- [Condition 1]

### Do NOT Use When (Escalation Triggers)
- [Trigger 1]

### Variables
| Variable | Description | Example |
|---|---|---|
| {{requester_name}} | [what it is] | [example value] |

### Subject Line
[Subject template with {{variables}}]

### Body
Dear {{requester_name}},

[Purpose of the NDA]
[Standard terms summary]
[Execution instructions]
[Timeline expectations]

### Follow-Up Actions
1. [Action 1]

### Notes
[Any special instructions for users of this template]
```

To fill the Variables table, the team asks what differs from one use to the next, such as names, dates and specifics. Legal requirements and standard language remain fixed text. The skill's Template Creation Guide asks for clear variable names and offers `{{requester_name}}`, `{{response_deadline}}` and `{{matter_reference}}` as models.

For the wording, the guide calls for clear and professional prose that spares business readers unnecessary legal jargon. All legally required elements must appear, and every piece of variable content needs a placeholder. If the template will be used for email, it should include a subject line template as well.